After a cleanup command wandered into the wrong directory on a colleague's laptop, a web agency's administrator wants shell commands from Claude kept to the folders where client projects live.

In Claude Desktop on 3P, she lists those folders in `allowedWorkspaceFolders`. For Code sessions, the key has two effects. As managed policy, it produces a filesystem sandbox for shell commands; this outranks user and project settings, but a separately deployed Claude Code policy can replace it. The roots are also passed as `additionalDirectories` at launch, and that part always applies, independent of managed-settings precedence.

She shouldn't assume the sandbox covers everything. The filesystem sandbox doesn't run on every device, and even where it runs, hooks, local MCP servers, mods and other processes run outside it.